The Message Batches API supports up to 300k output tokens when a request carries a beta header and uses a supported model. The header value is:

```text
output-300k-2026-03-24
```

Supported models are Claude Opus 5.5, Claude Opus 5, Claude Opus 4.8, Claude Opus 4.7, Claude Opus 4.6, Claude Sonnet 5.5, Claude Sonnet 5, Claude Sonnet 4.6, and Claude Haiku 5.5. Claude Sonnet 5.6 is absent from that list. Its stated max output is 128K tokens, which is the synchronous Messages API limit.